`cmek_key_revoked` explains an empty message in a local session transcript returned by the Compliance API at GET `/v1/compliance/apps/sessions/local/{local_session_id}/messages`. It is a value of the `reason` string inside a `provenance` object of type `content_unavailable`. The value means that the turn's content is encrypted under the organization's customer-managed key and that this key is unavailable, so the endpoint cannot return the content.